A code-review bot on Claude Opus 4.7 has a growing monthly bill. Its maintainer wants lower rates without giving up room for large pull requests.

Claude Opus 5.6, the current Opus model, has lower per-token prices and the same limits:

| | Claude Opus 4.7 | Claude Opus 5.6 |
| :-- | :-- | :-- |
| Input / output per million tokens | $5 / $25 | $4 / $20 |
| Context window | 1M | 1M |
| Max output | 128K | 128K |
| Thinking | Adaptive | Adaptive (always on) |
| Default effort (Claude API) | `high` | `medium` |
| Reliable knowledge cutoff | Jan 2026 | Oct 2026 |

Adaptive thinking lets the model decide how much to think, steered by the effort parameter. If the bot never sets effort, migrating moves it from `high` to `medium`, which the maintainer should account for when testing.